**A checklist before swapping Haiku 4.5 for Haiku 5.5**

Changing only the model ID may leave an integration returning 400 errors. Before moving Claude Haiku 4.5 code to Claude Haiku 5.5 (launched October 7, 2026), search the requests for these patterns, any of which can trigger that error:

1. A prefilled assistant message.
2. A sampling parameter: `temperature`, `top_p`, or `top_k`.
3. Manual extended thinking, set with `budget_tokens`.
4. Thinking blocks sent back after an edit to earlier turns, `tools`, or `system`.